A Linux administrator at a mapping company has a shell script that works at her prompt but produces nothing above the message box in Claude Desktop. The log tells her it failed without showing what the script complained about.

Her script is the status line program for Claude Desktop on third-party (3P), and the `sessionStatusLine` entries in `main.log` don't include its output. On macOS or Linux, she can see the program's own error messages by running it in a new terminal window with Claude Desktop's working directory and `PATH`:

```bash
cd /
echo '{"session_id":"test","cost":{"total_cost_usd":1.24}}' | env -i HOME="$HOME" PATH=/usr/bin:/bin:/usr/sbin:/sbin /opt/example/bin/status-line
echo "exit code: $?"
```

The second command pipes a line of test session JSON to the program, with her own program's path in place of `/opt/example/bin/status-line`. The last command prints the exit code. Any code other than 0 hides the line, and 127 means a command wasn't found.